**Q: Once I've revised my Claude prompt and tested it again, I'm finished, right? Or do I start over from scratch each round?**

Neither. The prompt engineering cycle in Claude Academy's course Claude with Google Cloud's Vertex AI has five steps: set a goal, write an initial prompt, evaluate it, apply prompt engineering techniques, and re-evaluate. Only the last two are repeated. You apply a technique, re-evaluate, and keep alternating between those two until you are satisfied with the performance. One revision is therefore not automatically the end, and you don't return to writing a new first draft. Each iteration should show measurable improvement in your evaluation scores.